**How much of a Doctolib engineer's time still goes to writing code?**

Roughly 20%, by Doctolib's own estimates as reported in Anthropic's Claude Code case study. Before AI, writing code took 40 to 45% of an engineer's time, so the share roughly halved over about a year, while time spent on review and specifications grew. These figures are internal estimates from Doctolib. Jean-Claude Kuo, Staff Product Manager at Doctolib, commented: "Overall, this shift illustrates how Claude is helping our teams move from execution-heavy workflows toward more thoughtful, review-driven, and cross-functional ways of working."